# Exercises: session parameters for Managed Agents in Rust

These problems use the Anthropic Rust SDK and Claude Managed Agents (beta). A budget is the spending cap on a session. Try each one before reading its solution.

**1. Convert.** Which dollar caps do `.amount("500")` and `.amount("2500")` set?

*Solution.* The amount counts cents, so they set $5 and $25.00.

**2. Fill the gap.** Which value belongs in `.async_tools(____)` to enable async tools, and where is it imported from?

*Solution.* `BetaManagedAgentsSessionAsyncToolsParams::enabled()`, from `anthropic::types::beta::sessions`.

**3. Find the flaw.** A plan reads: create the session now, and add a budget once its first messages show how large the job is.

*Solution.* The second half is impossible. A budget can't be added once the session exists, so `.budget(BetaManagedAgentsBudget::limit(cap))` must be chained onto `SessionCreateParams` before `client.beta().sessions().create(params)` runs.

**4. Write it.** Given `client`, `agent_id` and `environment_id`, start a session with async tools and a $25.00 cap.

*Solution.*

```rust
let cap = BetaMonetaryAmount::builder().amount("2500").currency(BetaCurrency::Usd).build();
let params = SessionCreateParams::builder()
    .agent(&agent_id)
    .environment_id(&environment_id)
    .build()
    .async_tools(BetaManagedAgentsSessionAsyncToolsParams::enabled())
    .budget(BetaManagedAgentsBudget::limit(cap));
let session = client.beta().sessions().create(params).await?;
```

**5. Modify it.** Change solution 4 so that the cap is $5.

*Solution.* Only the string changes: `.amount("500")`. Writing `"5"` would mean five cents.